Hannah, a data platform lead, wants Claude to work with her company's warehouse data. She scrolls through the **Add a connector** list in Claude Tag looking for BigQuery, doesn't find it, and assumes it isn't supported.

Claude Tag has connection guides for two data warehouses, BigQuery and Snowflake. BigQuery carries the label (custom), and services with that label don't appear in the **Add a connector** list. Hannah adds it by choosing **Custom connector** and following the Connect BigQuery guide. Snowflake, which another department uses, has no such label and is covered by Connect Snowflake.

Either guide explains the dedicated account to create, the credential to enter, and the **Allowed websites** value, meaning the URL to allow. She should not use her personal login, since all members of a channel where the connector applies can use it through Claude.